Nine days ago a gift shop started carrying a new line of ceramic mugs. They sold briskly in the first week, and the owner asks how much demand that implies for the year. The inventory-planner skill in Anthropic's small-business plugin does not have Claude multiply that week out.

The skill sizes reorders on 28-day velocity, which is units sold in the last 28 days ÷ 28. An item with under 28 days of sales history has no reliable 28-day velocity. For such new items, Claude is told to say "not enough history" by SKU (the code that identifies each product) rather than annualize a single week. The shop owner would see that note against each new mug's SKU in place of a projected figure.